**Incident review: hand-written retries from Claude Sonnet 5.5 kept failing**

*Background.* A coding agent on the Claude API ran on Claude Sonnet 5.5. After a refusal, its own code resent the request with the fallback credit token, which redeems the credit from the refused request. The target was `claude-sonnet-5`, the only permitted fallback model of Claude Sonnet 5.5. Claude Sonnet 5.6 has two, `claude-sonnet-5-5` and `claude-sonnet-5`.

*What was wrong.* The retry code copied the request and swapped only `model`. Three things in the copy didn't belong there.

First, the copy kept this setting:

```json
{"thinking": {"type": "between_tools"}}
```

No model other than Claude Sonnet 5.5 accepts `between_tools`. A retry can drop `thinking` or pick a type that the fallback model accepts, but the credit token survives only the drop, and only when the refused request sent the `server-side-fallback-2026-07-01` beta.

Second, the copy still had `fallbacks`. That field has to be removed from any retry that sends a credit token.

Third, some conversations had `system` messages inside `messages`, which Claude Sonnet 5 doesn't support.

*Changes made.*

- First requests now send `server-side-fallback-2026-07-01`, and token retries omit `thinking` altogether.
- Token retries strip `fallbacks`. They change nothing else unless the credit's rules on fields that must match allow it.
- When `messages` contains `system` messages, the retry leaves them out and goes without a token. The agent's stored history keeps those messages, and only the outgoing retry loses them.